An automated refactor at a campground booking company rewrote several handlers into the form `left_click = async (ctx, input) => { ... }`. The affected TypeScript class is the one through which Claude operates a desktop reservation program.

That change should be reverted. The class is a driver for the computer toolset, which is in beta in the TypeScript and Python SDKs, and in TypeScript its tools are written as class methods, not as arrow-function fields:

```typescript
class MyDesktop extends BetaAbstractComputerToolset20260801 {
  constructor(private display: Display, options: BetaComputerToolsetOptions = {}) {
    super(options);
  }

  protected override async left_click(
    ctx: BetaToolsetCallContext,
    input: BetaComputerLeftClickInput
  ): Promise<void> {
    await this.display.click(input.coordinate, input.text);
  }
}
```

`Display` stands for the company's own wrapper around the desktop. The same method form applies to every other tool in the driver, including `screenshot`, `cursor_position`, `key` and `type_`.